# Automating API key management with the Admin API on Claude Platform

The Admin API manages a Claude Platform organization. Organization admins who want to automate the management of API keys can use its endpoints, among them List API Keys and Retrieve API Key.

What these endpoints reveal about a secret is limited. A response carries a partly hidden hint of the key's secret and never the secret itself, so a script can't use List API Keys or Retrieve API Key to recover a working credential. Anyone who needs a key creates one on the API keys page in the Claude Console, at `platform.claude.com/keys/api-keys`.

The Admin API does report a key's state, which helps when retiring a workspace key, the legacy key type that acts as no one. After the replacement key is deployed, retirement goes in sequence: disable the workspace key on the Console's API keys page, confirm that requests continue to succeed, and then delete it. The `status` value follows along:

| Action | Reported `status` | Reversible? |
|---|---|---|
| Disable | `"inactive"` | Yes, with **Re-enable** |
| Re-enable | `"active"` | Not applicable |
| Delete | `"archived"` | No |

A deleted key still shows up in List API Keys. Re-enabling a disabled key isn't possible while **Allow creating new API keys** is turned off.

Developers on Claude Platform on AWS get their credentials elsewhere. That offering uses its own keys, and the place to create them is the AWS Console.